**Completing an MCP tool call that asked for input**

After a Model Context Protocol (MCP) 2026-07-28 server answers a tool call with `"resultType": "input_required"`, the client sends `tools/call` again. Reusing the first request's JSON-RPC `id` is not allowed, because the two values MUST be different. The parameters carry `name` and `arguments` once more, along with any `requestState` the server supplied. An answer to an input request named `github_login` looks like this:

```json
{"github_login": {"action": "accept", "content": {"name": "octocat"}}}
```

That object is the value of the retry's `inputResponses` parameter.